**Q: Added one workspace to a Claude API telemetry destination's list. `updated_at` didn't change. Bug?**

Not a bug. A telemetry destination in the Claude API (beta) can carry a workspace list, used when its `workspaces.type` is `"include"` or `"exclude"`, and the two ways of changing that list are treated differently. Adding or removing a single workspace on the list leaves the destination's `updated_at` unchanged. An update to the destination itself that changes the list does change `updated_at`.

So an unchanged timestamp doesn't guarantee that the list is the same as before. If you use `updated_at` to detect configuration changes, remember that single-workspace additions and removals won't show up in it.